A student must attempt a section of a client letter once before Claude offers to fill it in, under the default teaching mode of the `client-letter` skill in Anthropic's legal-clinic plugin (anthropics/claude-for-legal). The skill directs Claude to supply the letter's structure plus a checklist of required elements, plain-language targets and the sign-off the student practice rule calls for. The student drafts each section, and Claude comments on register, reading level, required elements and omissions. This mode is the `pedagogy_posture` value `guide`.